The anthropics/claude-desktop-buddy repository, Anthropic's reference firmware for an ESP32 desk pet that connects to Claude, turns down several kinds of change. Under "What we won't take," its CONTRIBUTING.md lists new features, new pets, new screens, ports to other boards, refactors, style changes and dependency bumps. Ports to other boards belong in forks. A contributor who cannot tell whether a change falls among the accepted or the rejected kinds is told that it is likely in the rejected group.